**Q: DevTools is open in Claude Desktop and the console is empty, so my widget isn't throwing any errors. Correct?**

Not necessarily, because the host's main console stays silent about widget errors. An MCP-app widget runs in an iframe with its own console. The debugging steps in the `build-mcp-app` skill of Anthropic's `mcp-server-dev` plugin are to open DevTools in Claude Desktop with View → Toggle Developer Tools, then change the context dropdown at the top-left of the Console tab from "top" to the widget's iframe. Content Security Policy (CSP) violations, uncaught exceptions and import errors all surface in that iframe context.